**Logs: metadata only, Admin only (Claude Platform on AWS)**

**Logs** in the Claude Console lists metadata for each request on Claude Platform on AWS, such as time, model, workspace, token counts, and status. Prompts and responses are left out of the entries. Opening the page requires the Admin role. It doesn't use the AWS gateway, so its requests reach Anthropic directly and IAM action checks aren't applied.